**My load test was full of errors, yet CI went green**

*I assumed an MCP Inspector `--load` run would fail the pipeline if lots of calls errored. Mine had a terrible error rate and still exited 0. Is that a bug?*

That is the intended behavior. In the MCP Inspector CLI, a `--load` run that completes exits `0` whatever its error rate, unless you set a threshold or a baseline. To make it gate the pipeline, give it a limit, for example `--load-max-p99 250` to fail when p99 latency is above 250 ms.

A breach of a threshold or of the baseline budget exits `10`. The summary is printed first, so you still see the numbers. The JSON error line on stderr has a `code` that names the failed check, such as `load_p99_exceeded` or `load_regression`.